Fifteen minutes is the wait after an organization edits an existing list of blocked Microsoft Purview labels. Once that time has passed, the user reloads the Claude Office add-in (Excel, PowerPoint, Word, or Outlook) and reopens any document they have open. The very first blocked label is a separate case: an add-in that was open beforehand performs no label checks until the user reopens it. These timing rules apply to sensitivity label blocking on Enterprise plans.